Why does a Kubernetes cluster running self-hosted Claude Managed Agents keep filling up after a schedule is added? Each scheduled run gets a new session, the server leaves finished sessions unarchived, and each one retains its volume. Twenty-four hourly runs at 10 GiB apiece come to 240 GiB per day, and that growth continues until the sessions' volumes are freed. The 10 GiB figure applies unless you alter the setting `sandbox.workspace.size`.